Validate Plugin Marketplace Repository and Validate Plugin Marketplace Archive are two beta Organization endpoints of the Claude API. Both report whether a plugin marketplace would synchronize into claude.ai, and neither connects the marketplace or stores it. The repository endpoint checks a marketplace held in a public GitHub repository. The archive endpoint checks one uploaded as a `.zip` of the marketplace directory.

```
POST /v1/organizations/plugin_marketplaces/validate_repository
POST /v1/organizations/plugin_marketplaces/validate_archive
```